**Q: I just finished a project write-up as a Claude Doc, and now my manager wants slides. Do I start over and explain the whole project to Claude again?**

There's no need to start over. Once you have one artifact (work Claude builds and keeps open beside your conversation, like your doc), you can have Claude build the next one from it without explaining the work again. Ask for the new format and point to the existing artifact: "Turn this Claude Doc into a six-slide deck."

Claude Docs and Claude Slides are both on every plan, including Free. On Team and Enterprise plans, an owner of your organization decides which kinds of artifacts you can use.